Seven kinds of sequence motif are tallied, singly and as a total, when a binder is checked for chemical liabilities: N-terminal Gln, N-X-S/T sequons, Asp-Pro, Asp-Ser, Asp-Gly, Asn-Ser and Asn-Gly. The last four are also located on the structure as exposed or in the interface with the partner, as are Met and Trp residues. Cysteines are counted too, along with any left unpaired in the structure. This set is the chemical-liabilities group of the developability descriptors in the Binder Gauntlet back-tests page.